You opted in to live previews on a Claude Managed Agents (beta) stream, and still there is no incremental text, only complete buffered events. Missing `event_start` and `event_delta` events have two causes. The first, a connection opened without `event_deltas[]`, is ruled out if the opt-in is on this very connection. The second is that the work took place on another thread, such as a subagent's, since a connection never previews a thread other than its own. Finding the thread that ran takes a call to `GET /v1/sessions/{sid}/threads`.